Grain is a meeting tool listed in the Claude marketplace on claude.com, where it carries the tagline "Put your meetings to work" and can be added to Claude. Its listing says that Grain captures and transcribes meetings on the platforms where people already hold them. Four of those platforms are named, Meet, Zoom, Teams and Slack, and the list ends with "and more", so it is not presented as complete.